A paralegal opens an email carrying several agreements and links to further documents, and she wonders what software could do with such a pile. According to Anthropic's case study on Wordsmith, the company's Claude-based legal platform now processes email bundles with hundreds of pages of contracting data. It deconstructs the agreements, analyzes them against 300-point playbooks (lists of points to check each contract against), scrapes the linked documents, and produces fully marked-up Word documents. The case study puts the accuracy at "high-90%." Wordsmith CEO Ross McNairn compared the workflow to manual review: "This does what would have taken 3 or 4 days from a paralegal." The deliverable is a marked-up Word file, and the accuracy figure is the case study's claim.